**Is Claude's mobile dictation English-only?**

My parents speak Ukrainian and Russian, and I figured spoken prompts would only work in English. Which languages can they actually use?

**Answer:** Both of their languages are supported. Dictation, which lets you speak a prompt in Claude for iOS or Claude for Android and send it as text, is currently available in 12 languages: English, French, German, Hindi, Italian, Japanese, Korean, Portuguese, Russian, Spanish, Turkish, and Ukrainian. Support for every language on that list other than English is in beta, so Ukrainian and Russian dictation both carry that status. Your parents will select a preferred language the first time they use dictation, and they can change it later through the "Speech Input Language" setting.